**My API key's scope says "organization" and has no workspace ID. What does that mean?**

I disabled a key through the Claude API, read the response, and found only `{"type": "organization"}` under `scope`. Can any key end up like this?

Only certain keys can. In the `BetaAPIKey` object that the beta Disable API Key endpoint returns, a `scope` of `{"type": "organization"}` means that the key has no Workspace and belongs to the organization. Just two kinds of key can have this scope: an Admin API key, or a principal-bound API key, meaning one that acts as a User or a Service Account. A key that belongs to a Workspace shows `{"type": "workspace", "workspace_id": "wrkspc_..."}` instead.